**Which setup instructions apply where? We might offer EFS to customers on several platforms.**

Enterprise Frontier Safeguards (EFS) for customer traffic is in beta on select Claude models, and the route depends on the platform:

- **Claude Platform:** the main setup steps are written for it.
- **Amazon Bedrock:** it has its own steps to apply and set up.
- **Claude Models on Google Cloud (Google managed):** follow the Google Cloud setup steps for platforms.
- **Claude Models on Google Cloud (Anthropic managed) and Claude Platform on AWS:** both follow the setup on other platforms.
- **Any other platform where EFS can be offered:** contact your cloud provider's account team.

Model coverage differs too. Amazon Bedrock (bedrock-runtime) and the Google managed option support Claude Fable 5.2, Claude Fable 5.1 and Claude Fable 5.